**Q: We have services in several languages, all using the Claude SDK tool runner. I assumed the loop limit was spelled `max_iterations` everywhere. Is it?**

Not in every SDK. The setting is the optional cap on how many iterations the tool runner (beta) goes through while running Claude's tool calls, and its spelling depends on the language. Python, TypeScript and Ruby use `max_iterations`. In C# and PHP it is `maxIterations`. Java exposes it as `.maxIterations()`, and Go names it `MaxIterations`. The behavior is the same under each name: the runner stops when it reaches the cap. Without a cap, it continues until Claude sends a message with no tool use or your code leaves the loop with `break`.